**Q: I think I found a bug. My Claude Messages API request used server tools, and the `usage.output_tokens` figure came back larger than the `max_tokens` I set. Isn't `max_tokens` a hard cap on the whole request?**

This is expected behavior. `max_tokens`, the maximum number of tokens to generate before stopping, applies to each call to the requested model rather than to the request as a whole. A `POST /v1/messages` request that uses server tools can call the model more than once, and the limit applies to each of those calls. As a result, `usage.output_tokens` can exceed `max_tokens`. If your code assumes that `usage.output_tokens` never goes above `max_tokens`, that assumption doesn't hold for requests that use server tools.